UTM and Parallels are the two tools that the README of the computer-use-best-practices quickstart (anthropics/claude-quickstarts) names as supporting macOS guests. They come up because the README tells users to run the agent inside a disposable macOS virtual machine (VM). The authors say that they use these tools internally for this purpose, that they are not affiliated with either project or company in any way, and that they do not endorse them over alternatives.